**`forceLoginOrgUUID` and third-party inference configuration**

`forceLoginOrgUUID` in the Claude Desktop policy, which restricts sign-in by claude.ai organization, also affects third-party providers. If people set up their own third-party inference configuration in the app, Claude Desktop ignores it from the next launch after the key is deployed. An administrator who wants people to stay on Amazon Bedrock, Google Cloud's Agent Platform, Microsoft Foundry, or an LLM gateway deploys a configuration to their computers in that same Claude Desktop policy.